**Five tools for wearable-based memories in Claude**

Five tools named `list_memory`, `search_memory`, `read_memory_notes`, `fetch_transcript` and `get_live_context` appear together in one Claude marketplace listing. They belong to the plugin Areta, whose tagline is "Bring your real-life context to Claude". The memories that Areta works with come, according to its listing, from conversations captured with the user's wearable.